**Q: Bedrock Managed Agents: way to tag a session with my own IDs? Any limits?**

Use the optional `metadata` parameter when you create the session with the beta Claude Managed Agents endpoint on Amazon Bedrock, `POST /anthropic/v1/sessions`. It is a map of arbitrary key-value pairs attached to the session, and the values are strings.

Three limits apply. A session can carry at most 16 pairs, each key can be up to 64 characters, and each value can be up to 512 characters.

```json
"metadata": {
  "project": "catalog-refresh",
  "job_id": "4821"
}
```

The job number above is written as `"4821"`, in quotes, because the map holds strings.